**Q: We're moving our MCP tunnel lookups off the old organization endpoint. I assume swapping the URL is the whole job?**

The URL is only one of three changes. Going from the deprecated Admin API Get Tunnel endpoint to its replacement on the Claude API means updating all of these:

- **Path:** `/v1/organizations/tunnels/{tunnel_id}` gives way to `/v1/tunnels`.
- **Beta header:** the `anthropic-beta` value goes from `mcp-tunnels-2026-05-19` to `mcp-tunnels-2026-06-22`.
- **Scope:** `org:manage_tunnels` is replaced by `workspace:manage_tunnels`, which a WIF token must carry.

Plan for the credential change along with the code change, since the new endpoint is used with a WIF token. The old path, header and scope keep working during the migration window, after which the Admin API endpoint will be removed.